**Order of cleanup for a Claude-controlled desktop**

Two things need closing when a computer use session ends: the SDK's toolset and your connection to the display. The toolset comes first and the connection second, so that the desktop doesn't close while a call is using it. In a driver that extends the beta class `BetaAbstractComputerToolset20260801` in Anthropic's TypeScript SDK, both steps live in an overridden `close()`.

```typescript
override async close(): Promise<void> {
  await super.close();
  await this.display.close(); // your own display wrapper
}
```

A driver written with the Python SDK follows the same order, starting with `super().close()`.